**Our cloud admin just messaged that the Anthropic verification setup is done. What do I press, and is my progress stored on my account now?**

Click **I've granted access** in the Verification Portal, which is the step that follows a finished cloud-side setup. From that click onward, the portal saves the linking attempt. The saved attempt lives only in the browser where you clicked, so don't expect to find it in another browser or on another computer, even when you sign in as the same person. Stay in that browser for the remaining steps of linking your AWS account, Google Cloud project or Azure subscription, including the **Verify** click.